Code that parses the Claude Enterprise group list should expect seven fields per group. Identity comes from `type` (`"rbac_group"`), an `rbac_group_`-prefixed `id` and `name`. Origin is in `source_type`, attached roles are `rbac_role_`-prefixed IDs in `role_ids`, and the timestamps are `created_at` and `updated_at`. The groups arrive in a `data` array, accompanied by `has_more` and `next_page` at the top level. This is the response shape of the Admin API's `GET /v1/organizations/rbac_groups`.